The Tinyphone plugin for Claude lets a user manage iPhones by asking Claude. According to the plugin's marketplace listing, the user can ask to see or change four things on any phone: its mode, its apps, its websites and its Apple settings. Claude can also be asked to find a lost phone. Tinyphone for Mac on macOS 27 is needed.